A data engineer at a regional airline loads Claude Enterprise activity into the company warehouse each night. One table tracks overall activity, and another joins per-person usage to the staff directory by email. On API version `2026-10-21`, the first table stops growing and the join matches nobody.

Both symptoms trace to renamed response fields in the Claude Enterprise Analytics API, whose old names are no longer returned:

* Activity summaries now arrive in `data`. The loader was reading `summaries`.
* Per-user usage reports and per-user cost reports identify the person with `actor.email_address`. The join was keyed on `actor.email`.

The fix is to point the activity loader at `data` and to key the join on `actor.email_address`. If the warehouse also ingests the per-user cost report, that mapping needs the same email change.